**Q: What happens in Claude Security's early reachability audit when it's unclear whether pre-auth code was meant to be there?**

The skill tells Claude to classify the item as unknown and ask the user, provided the evidence is genuinely ambiguous. The early reachability audit is stage 2 of the attack-surface-analysis skill in the Claude Security plugin for Claude Code, and it sorts paths that run before authentication, without victim interaction, or before a required state transition into intended-early and unintended-early. It notes that early reachability is often deliberate and necessary, so being early is not treated as a mistake in itself. The two cases must be separated with recorded evidence, never by assumption.